**Q: We already read local sessions through the Claude Compliance API. I assume Cowork sessions started from claude.ai on the web or a phone need a separate key?**

No new key is needed. The remote session endpoints and the local ones both take your existing Compliance Access Key with the `read:compliance_user_data` scope. Only the path differs for Cowork sessions started on claude.ai web or mobile:

```
GET /v1/compliance/apps/sessions/remote
GET /v1/compliance/apps/sessions/remote/{session_id}/messages
```

Use the first call to list sessions and the second to get the transcript of one session. Remote Cowork transcripts arrived on August 3, 2026, as a beta for Claude Enterprise organizations, and the session endpoints came out of beta for Cowork sessions on August 26, 2026.